# Code review: a transcript renderer for the TypeScript Agent SDK

The submitted code renders results from three built-in Claude Code tools: `Bash`, `AskUserQuestion` and `Read`.

```typescript
import type {
  AskUserQuestionOutput,
  BashOutput,
  FileReadOutput,
} from "@anthropic-ai/claude-agent-sdk/sdk-tools";

function commandErrors(out: BashOutput) {
  return out.stderr;
}

function userReply(out: AskUserQuestionOutput) {
  return Object.values(out.answers).join(", ");
}

function pageImages(out: FileReadOutput) {
  return out.type === "parts" ? out.pages ?? [] : [];
}
```

**`commandErrors` reads the wrong field.** In `BashOutput`, `stderr` isn't the command's error stream. It contains notices added by the tool, for example a shell working-directory reset. Whatever the command wrote to stderr is interleaved with its regular output in `stdout`. Rename the function to `toolNotices` and render `stdout` for the command's own messages.

**`userReply` ignores freeform replies.** `answers` is a `Record<string, string>`, but a user can type a reply instead of answering the structured questions, and that text lands in the optional `response` field. When `response` is present, Claude is given "The user responded: …" rather than the per-question answer list, so the transcript should prefer it:

```typescript
function userReply(out: AskUserQuestionOutput) {
  return out.response ?? Object.values(out.answers).join(", ");
}
```

The renderer could also display what was asked. `questions` lists each `question`, `header`, `multiSelect` flag and `options` array, where an option has `label`, `description` and an optional `preview`. The type's remaining optional fields are `annotations` and `afkTimeoutMs`.

**`pageImages` returns an empty array for emitted results.** On the `"parts"` variant, `pages` exists in-process only and is absent from the emitted `tool_use_result`. The page-image bytes travel as image blocks in the `tool_result` content, so read them from there. The optional `firstPage` gives the document page number of the first extracted page.